**`system.message`: which model the support check uses**

`system.message` is the Claude Managed Agents (beta) event for appending system-level context to a session, and only some models support it. The support check looks at a single model, the agent's primary one. No other model enters into it. For example, an agent with Claude Opus 4.8 as its primary model passes the check, and an agent with Claude Sonnet 5 as its primary model does not.